**Resource contents in MCP: `text` and `blob`**

Resource contents are the data that a Model Context Protocol (MCP) server returns for a resource, and in specification version 2026-07-28 they are either text or binary. The two forms are told apart by the field that holds the data. Text content goes in a `text` field:

```json
{
  "uri": "file:///example.txt",
  "mimeType": "text/plain",
  "text": "Resource content"
}
```

Binary content goes in a `blob` field, whose value is base64-encoded data:

```json
{
  "uri": "file:///example.png",
  "mimeType": "image/png",
  "blob": "base64-encoded-data"
}
```